An alert bot posts that `mq-depth` is firing, an engineer picks it up, checks a metrics panel, the coordinator logs and the releases feed for recent deploys, blames a "serialized giant PR again", splits the batches, and closes the incident at the +20m mark with "metrics back to baseline." None of this happened. The engineer, Dan Kovac, is invented, and the thread is marked "FICTIONAL — test fixture" in its title. It is sample data from Anthropic's On-Call Kit, the anthropics/oncall-kit repository on GitHub, where it is stored as `test-fixtures/corpus/threads/INC-2020.md`.